Testing an open-air cinema's ticket assistant from the terminal, a developer got Claude to ask for the weather, fetched it, and drafted a follow-up holding nothing except the reading.

A cURL follow-up in Claude tool use carries more. It includes the `tools` definition again, and `messages` replays Claude's assistant turn, with its text and `tool_use` block, between the original question and the `tool_result`. The body posted to `https://api.anthropic.com/v1/messages` looks like this:

```json
{
  "model": "claude-opus-5-6",
  "max_tokens": 16000,
  "tools": [{
    "name": "get_weather",
    "description": "Get current weather for a location",
    "input_schema": {
      "type": "object",
      "properties": {
        "location": {"type": "string", "description": "City name"}
      },
      "required": ["location"]
    }
  }],
  "messages": [
    {"role": "user", "content": "What is the weather in Paris?"},
    {"role": "assistant", "content": [
      {"type": "text", "text": "Let me check the weather."},
      {"type": "tool_use", "id": "toolu_abc123", "name": "get_weather", "input": {"location": "Paris"}}
    ]},
    {"role": "user", "content": [
      {"type": "tool_result", "tool_use_id": "toolu_abc123", "content": "72°F and sunny"}
    ]}
  ]
}
```

His script therefore has to keep the first response's assistant content until the second call is built.